A hotel's housekeeping scheduler has one catch-all branch: whenever a response from `claude-haiku-5-5` arrives without a token for picking the turn up, the code wipes the output and begins again. The branch also fires on responses whose stop reason is `tool_use` or `end_turn`.

The branch is too wide. Resumable Messages (beta, header `resumption-2026-10-08`) offers three recoveries for a missing token: retry an earlier resuming request, start again, or ask Claude to continue. They are meant for a turn that meets two conditions together. The turn is unfinished, and no token that can be used is available.

Stops with `end_turn` or `tool_use` have separate steps of their own, defined for those stop reasons. The scheduler should check the stop reason first, send those two cases to their own handlers, and reserve the three recoveries for the remaining unfinished turns.